**Q: How are machines and their positions stored in a claude-for-manufacturing floor layout? Pixels?**

Positions are normalized 0 to 1 on the drawing, with the origin at top left, and that includes `Box`, written as `x,y,w,h`. Anthropic's claude-for-manufacturing plugin stores machines in one pipe table, with one row per labelled shape on the drawing. All eight columns are required: `Label`, `Asset`, `Asset name`, `Box`, `Zone`, `Read`, `Status` and `Confirmed at`. Unlabeled shapes that the person said are not machines get no row. Here is a row from the floor layout contract's worked example:

```
| Label | Asset | Asset name | Box | Zone | Read | Status | Confirmed at |
|---|---|---|---|---|---|---|---|
| Mazak QT250 | MAZAK-QT-01 | Mazak QT250 | 0.07,0.16,0.16,0.22 | Cell A | clear | confirmed | 2026-11-10 |
```